Creating environments, locales and tags in Contentful is what three similarly named tools cover: `create_environment`, `create_locale` and `create_tag`. Deletion is covered for environments by `delete_environment` and for locales by `delete_locale`. Each of these five identifiers is found in the tool list of a Claude marketplace plugin for managing Contentful content from Claude, named Contentful MCP.